Three instructions push the agent in the Agent SDK workshop's account-intelligence breakout from Anthropic past a plain summary. One directs it to past contact with the customer, including quarterly business review (QBR) notes: "Review interaction history — support tickets, QBR notes, recent touchpoints". Another points it at sales guidance: "Check the sales playbooks for relevant signals — churn risks, upsell triggers". The third asks for judgment: "Don't just summarize the data — interpret it." All three are part of the dig-deeper prompt that participants start with, the `SYSTEM_PROMPT` defined in `config.py`.